With a deadline close, a portfolio manager's assistant has company notes and a spreadsheet but no valuation and no graphs. She wonders whether she can get the finished report now and fill the gaps later.

Anthropic's initiating-coverage skill, part of the equity-research plugin in anthropics/financial-services, rules that out. It tells Claude not to start Task 5 (Report Assembly) unless Tasks 1-4 are all complete: company research, financial modeling, valuation analysis and chart generation. When any is missing, Claude is to stop immediately and tell the user which tasks must be done first. It is not to create placeholder content, substitute missing sections or assemble an incomplete report. The stated reason is that the report "requires ALL inputs to be publication-ready." The assistant's route is to request Task 3, then Task 4, one per request, and return to Task 5.